A developer who wants to configure security scans, triage the findings, discover APIs or set up CI/CD integrations can ask for each of these tasks in natural language from within the development workflow. The tool that makes this possible is the NightVision plugin in the Claude plugin marketplace, which draws on the scanning capabilities of the NightVision security testing platform.